A developer maintaining a Python utility wants to port it, but his tests are written in Python too and can't simply be pointed at the new version. Do successful ports always start with tests that work on both sides?

Not always, according to Anthropic's code migration guide of July 16, 2026. For the Bun migration from Zig to Rust, Jarred Sumner had a large test suite written in a third language, TypeScript. Anthropic notes that most projects will not have that. Mike Krieger's Python-to-TypeScript port offers a closer model for this developer. Krieger created a parity harness, a setup for checking the new code's behavior against the original, made of seven real-world scenarios. He treated any behavior change as a bug to be fixed.